**Q: Someone praised our install but griped about scheduling. Am I right that the review-reputation skill in Anthropic's Small Business plugin would have the reply cover the gripe too?**

Yes. For a mixed review, one containing both praise and a complaint, the skill says to answer both halves honestly. It observes that owners tend to reply only to the compliment, and that doing so reads as ducking the complaint. Its good example matches your case: "Thanks for the kind words about the install. You're right about the scheduling — we double-booked that Thursday and you paid for it. We've moved to same-day confirmation calls since. — Ray" That reply acknowledges the praise and then admits the scheduling failure directly.